`workspace_ids`, under `workspaces.include` or `workspaces.exclude` of the Anthropic Terraform provider's `anthropic_beta_telemetry_destination` resource, lists the workspaces that an OpenTelemetry destination covers or skips. It does not accept an archived workspace as a new entry. An archived workspace that is already on the list can stay there, but a replacement of the resource fails until you remove that workspace from the configuration.